**Briefing: session-level and repository-level parts of the Diversion plugin**

The Diversion plugin for Claude Code, listed in the Claude marketplace, bundles several parts. One way to sort them is by whether they concern the session in progress or the history of a repository.

**Parts tied to the session**

Three components run at defined moments:

- SessionStart runs when a session starts.
- PostToolUse runs after a tool call.
- SessionEnd runs when a session ends.

One command reports on the session. Typing `/checkpoint-status` displays the Diversion plugin checkpoint state, and its scope is the current session.

**A part tied to repository history**

The component called ask-analyst looks at commits and files. It has two intended uses. The first is any request that can be answered only by reading the AI conversations captured for Diversion commits. The second is a general question about repository files that benefits from blame combined with linked-trajectory analysis, where blame is the version-control practice of matching a file's lines to the commits that changed them.

**Telling them apart in practice**

A user who wants to see the plugin's checkpoint state while working is asking a session question, and `/checkpoint-status` answers it. A user who wants to know what was discussed with the AI around a particular Diversion commit is asking a history question, which is the kind of request that ask-analyst is meant to handle.